A veterinary clinic group lets staff ask Claude about appointment slots through its in-house scheduling servers. One Monday, the IT lead finds a zip of deployment notes on an open file share and can't yet tell which secrets it holds.

The link to Claude is a research preview MCP tunnel in Claude Enterprise, and its page under **Organization settings > Tunnels** in claude.ai says "Use connect tokens for this tunnel." For a page with that banner, or one that shows a **Beta token**, the leak response has three cases:

1. The Beta token could be exposed.
2. A Tunnels API key, cluster, host, or Owner's account could be exposed.
3. Anything else could be exposed.

The cases aren't alternatives. The team follows every one that applies, so an archive holding both the Beta token and an API key triggers two. The banner or token decides this path, not the **Beta** badge.